A user types "What repositories do I have?" and the application server first collects tools through its MCP client, using ListToolsRequest and ListToolsResult. It sends Claude the question with those tools, and Claude replies with a tool use request. The client forwards a CallToolRequest to the MCP server, which queries GitHub and returns a CallToolResult. The application server passes that tool result to Claude, then delivers Claude's answer to the user. This sequence is the full tool-use flow of the Model Context Protocol (MCP) with Claude.